An engineering manager notices that Claude Code edits files and runs routine commands for her team without prompting. Before she is comfortable with that, she wants to know what is being watched for while nobody is approving each step.

Her team's interactive terminal and VS Code sessions start in auto mode, where a classifier model checks actions before they run. It concentrates on the things you'd want a person to stop:

* `curl | bash`
* Production deploys and migrations
* Force pushes over other people's work
* Sensitive data sent to external endpoints
* Actions that look driven by content Claude read rather than by you

Blocked actions show up under **Recently blocked** in `/permissions`. The classifier is good at these judgments but can be wrong, what it treats as risky can be tuned, and an organization can turn auto mode off entirely. Her absolute rules belong in deny rules or hooks.